The `tools` array of an agent configuration in Claude Managed Agents (beta) determines which tools Claude has. Managed Agents supplies built-in tools, such as `bash` and `read`, and Claude uses the available ones autonomously within a session. The developer decides availability by what is listed in `tools` when the agent is created. With `client` as the Python SDK client, this call gives an agent the built-in toolset:

```python
agent = client.beta.agents.create(
    name="Repo Helper",
    model="claude-opus-5-6",
    tools=[{"type": "agent_toolset_20260401"}],
)
```